`FileDeleteResponse` is the Claude Compliance API's response for deleting a chat file. It has three fields:

```
type: optional "claude_file_deleted"
claude_file_id: string
id: string
```

`type` is a constant string confirming the deletion, with the default `claude_file_deleted`. `claude_file_id` is the ID of the file that was deleted. `id` is deprecated and always has the same value as `claude_file_id`, which should be used in its place.